**Q: Is there anything official-looking for using Wix from Claude, or am I out of luck?**

There is. The Wix connector has a listing in the Claude marketplace on claude.com, at claude.com/marketplace/plugins/wix-connector. The listing carries an "Add to Claude" option, which opens in a new tab. Its tagline sums up the scope in one line: "Create a website or online store, get a domain, and manage it all on Wix". That covers three jobs: building the site or store, getting a domain for it, and managing the result on Wix afterward. The same listing also names the connector's tools, among them ListWixSites and ManageWixSite.